**My Claude Skill loads fine, but I still tweak the results a little each time. Should I just live with the hand edits?**

Treat those edits as changes to make in the skill. Put the result next to the example you pasted into the skill when you created it, and ask two questions. Does it have the same structure? Does it have the same register, meaning that it reads the same way?

Anything you would still fix by hand is a line worth sharpening in the skill itself. If your weekly update skill keeps producing text that is too wordy for your manager to skim, tighten what the skill says about tone, then test it again in a new conversation.